Andre, an operations lead, sent three messages in his Cowork project's chat and got no response. Claude had been partway through a multi-step inventory cleanup, and he didn't want finished steps done twice.

His organization deploys Claude Desktop with its own model provider and has turned on the project coordinator, so he can restart Claude from the project:

1. Open the project's settings.
2. Choose **Advanced**.
3. Choose **Restart** next to **Restart Claude**.

Claude begins a new conversation. It sees which steps it had already taken, so that it doesn't repeat them.